`setup_template_version` is a read-only String on the `anthropic_beta_external_storage` data source in the Anthropic Terraform provider. It gives the version of Anthropic's setup template whose IAM role names the storage was found to use at activation, the point at which Anthropic checks the bucket. The value is null if no version was recorded, as for storage that is not yet activated or is not on S3.